Scheduled tasks in Claude Cowork, which run saved instructions on a recurring basis, move to the cloud automatically if you created them on your computer. Whether this happens depends on your plan. It applies on Pro, Max, and Ultra plans. On Team and Enterprise plans, it applies when Cowork in the cloud is turned on.